The OpenShell Policy Advisor guide (NVIDIA OpenShell v0.1.2) sets one goal for an agent whose network request was denied: "Draft the smallest policy proposal that allows the user's current task without giving the sandbox broad new network access." A proposal is a suggested change to the sandbox's network policy. The developer approves or rejects it, and the agent is told not to try to bypass policy.